`kane-pr-evidence`, a skill in the Kane CLI Agent Tests plugin on the Claude marketplace, writes a short "Tested" section that includes the acceptance criteria. Two conditions govern its use. The user must ask what was tested or ask for the testing section of a pull request description, and tests must have been run in that same session.